Triaging a reading library, organizing it, and letting Claude reach every word of everything the user has read are the uses claimed for one plugin in the Claude marketplace. Its listing states: "Using the exposed tools, you can trivially triage your library, organize your library, and give Claude access to every word of everything you've read." The plugin described this way is Readwise, which works with Readwise highlights and Reader documents.